Notes that Claude saves during a direct-message conversation in Slack are kept separately for that conversation. Each channel has its own notes as well, and there is also a set of workspace notes, which Claude saves from public channels. All three kinds are stored on Anthropic's side for the paired Slack workspace, and Claude Tag refers to them collectively as memory.